**Parsing JSON that follows a `<source>` quote in Python**

Python's `json.loads` fails on a model response that begins with a supporting quote in `<source>` tags, because the whole text is no longer valid JSON. This format comes from the quote-first prompt in Claude Academy's Introduction to Evals course, which also asks for `<source>none</source>` and then null when no supporting sentence exists. Parse only what follows the closing tag, where `text` holds the model's response:

```python
answer = json.loads(text.split("</source>")[-1])
```